**Q: I'm reviewing a shopping agent built on the anthropics/commerce-agents packages. Where do the reference agents put their cache breakpoints, and which code sets them?**

They place three, and all three come from `commerce_common/prompt_assembly.py`. A breakpoint ends a span of the request that the next call reads back from cache.

1. The last tool, marked by `with_tool_cache_control(tools)`.
2. The static system text, marked by `build_system_blocks(static)`. Nothing that changes per request goes in `system`.
3. The newest persisted message, marked by `build_request_messages(messages, rolling_breakpoint=...)`.

This list matches the order of the cacheable prefix, which runs `tools`, then `system`, then the messages. In the repository, `commerce_common/` is short for `commerce-common/commerce_common/`, so look for the file there.